In presenting a submitted MCP server, plugin, app, Skill folder, or other software in its directories, Anthropic may reproduce, display, and distribute the item's descriptions and documentation. The permission covers material the developer hands over as well as material made available through the software itself. Anthropic owes no royalty for this use, the licenses extend worldwide, and they are non-exclusive. A developer grants them by submitting under the Anthropic Software Directory Terms.